A subtitle-translation pipeline in Java takes its Claude tracing settings from environment variables that differ between staging and production. Now the developer must hand the client a specific tracer provider in code. Her first idea is to read each variable herself and copy it into a fresh options object so that nothing gets lost.

No copying is needed. In the Anthropic Java SDK, `OpenTelemetryOptions.fromEnv()` is the starting point that keeps the OpenTelemetry options `fromEnv()` read. Calling `.toBuilder()` on it lets her change one option and pass the result to `.openTelemetry(...)`:

```java
var envOptions = OpenTelemetryOptions.fromEnv();
var client = AnthropicOkHttpClient.builder()
    .fromEnv()
    .openTelemetry(envOptions.toBuilder()
        .tracerProvider(tracerProvider)
        .build())
    .build();
```

`tracerProvider` is her OpenTelemetry tracer provider, the object that creates spans. The nested trace options are changed in the same way, starting from `envOptions.traces().toBuilder()`.